The computer use tool on Claude Platform operates a full desktop, and so it subsumes most other tools. Claude receives screenshots and issues mouse and keyboard actions, which lets it drive any application that a human can. The tool is meant for arbitrary GUI interaction beyond the reach of more specific tools. Typical cases are legacy software that has no API, visual verification steps, and workflows that cross several desktop apps.